**Shift+Enter already works for me in iTerm2, so is `/terminal-setup` pointless? Separately, Claude Code's `/copy` isn't reaching my clipboard.**

The two questions are connected. Running `/terminal-setup` in iTerm2 enables "Applications in terminal may access clipboard", found under Settings → General → Selection, and that setting lets Claude Code's `/copy` command write to your system clipboard. The command is therefore useful in iTerm2 even though Shift+Enter works there without setup.

It detects iTerm2 even when you run it from inside tmux. Restart iTerm2 afterward, because the clipboard change takes effect only after a restart.